**Q: I'm new to the Claude Agent SDK for TypeScript. My agent edited a bunch of files and I'd like an "undo" button that puts them back the way they were at an earlier prompt. Ideally the user could see what would change first. Is there anything built in?**

Yes. The `Query` object has `rewindFiles(userMessageId, options?)`, which restores files to the state they had at the user message you name. It requires file checkpointing, so set the option `enableFileCheckpointing: true` when you call `query()`. For the preview step, pass `{ dryRun: true }`.

```typescript
// q was created with options: { enableFileCheckpointing: true }
// userMessageId is the ID of the user message to go back to
const preview = await q.rewindFiles(userMessageId, { dryRun: true });
console.log(preview);

await q.rewindFiles(userMessageId); // restore the files
```

Both calls resolve with a `RewindFilesResult`.